Not every accessibility need in Claude Code calls for screen reader mode, the opt-in mode that turns the terminal interface into plain text for tools like VoiceOver and NVDA. A user who relies on a screen magnifier sets the `CLAUDE_CODE_ACCESSIBILITY` environment variable. For reduced motion, the right choice is the `prefersReducedMotion` setting. Anyone who wants a colorblind-friendly color scheme changes the `theme` setting. These three options are the ones to use when the need is something other than a screen reader.